The `/matter-intake` skill in the litigation-legal plugin (anthropics/claude-for-legal) gives Claude an instruction for the case where the house risk calibration is thin. That calibration lives in `~/.claude/plugins/config/claude-for-legal/litigation-legal/CLAUDE.md` and supplies the severity and likelihood bands used in risk triage. When it is thin, the skill says "don't fake precision": Claude is to rely on the user's gut judgment and note the thinness.